A workload that sends one million input tokens and receives one million output tokens costs $30 at the base rates of Claude Opus 4.7: $5 for the input and $25 for the output. Running the same volume for $15 is possible because one request path halves the price of input and output alike. That path is the Batch API, which takes 50% off both directions for Opus 4.7.